**Why would I schedule two different plan commands for the Anthropic Terraform provider? One seems like plenty.**

The second command covers a specific case. Your scheduled `terraform plan` catches drift, meaning changes made outside Terraform. Running `terraform plan -refresh-only` alongside it shows you a federation rule that someone enabled in another workspace:

```bash
terraform plan
terraform plan -refresh-only
```

Timing matters for the refresh-only run. It reports that federation rule change only if no `terraform apply` has run since the rule was enabled. If an apply happened in between, a clean refresh-only result doesn't rule out that change.